**Q: How do I stop someone from replaying a token from our identity provider when it's exchanged with the Claude API?**

Use the `check_jti` boolean on the federation issuer, the record for your external OIDC identity provider. It controls whether the jwt-bearer exchange enforces JTI single-use, which is replay protection, for tokens from that issuer. Set it with `POST /v1/organizations/federation_issuers/{federation_issuer_id}`, authenticated with an `org:admin` OAuth access token:

```json
{"check_jti": true}
```

The setting has a limit: it applies only to assertions that carry a `jti` claim. Tokens without a `jti` are still accepted, with no single-use enforcement. To get the protection, make sure your provider puts a `jti` claim in the tokens it issues.